HTTP 200 together with a three-field JSON body signals that the Claude API has deleted an organization webhook endpoint. With placeholders standing in for the IDs, the body looks like this:

```json
{"id": "id", "type": "webhook_endpoint_deleted", "webhook_endpoint_id": "webhook_endpoint_id"}
```

This is the success response of Delete Organization Webhook Endpoint, a beta method called as `DELETE /v1/organizations/webhooks/{webhook_endpoint_id}` with the header `anthropic-beta: webhooks-2026-10-07`. Clients should take the ID from `webhook_endpoint_id`, since `id` is deprecated.